**For a test fixture, I need a mock of the block the Claude API returns after Claude's tool-calling code completes. Exact shape?**

With programmatic tool calling (Claude's code calling your tools from a code execution container, tool version `code_execution_20260120` or later), a completed run looks like this, with `stdout` shortened:

```json
{
  "type": "code_execution_tool_result",
  "tool_use_id": "srvtoolu_abc123",
  "content": {
    "type": "code_execution_result",
    "stdout": "Top 5 customers: [...]",
    "stderr": "",
    "return_code": 0,
    "content": []
  }
}
```

Make the fixture's `tool_use_id` equal the `id` of the earlier `server_tool_use` block that ran the code, since that is the block it points to. Whatever the script printed goes in `stdout`. Note the nesting: the outer type is `code_execution_tool_result`, the inner type is `code_execution_result`, and the inner object has its own `content` array, empty here.